Ravi, a platform engineer, set up a repository and a custom instruction for his team's Slack channel. The channel is shared between the company's engineering and product workspaces. Claude answers mentions there, yet it ignores the instruction and doesn't use the repository.

That is how Claude Tag, the Claude app for Slack, treats a channel shared across workspaces inside an Enterprise Grid. Claude answers when two conditions hold: every workspace in the channel belongs to one Claude organization, and an admin hasn't turned Claude off for these channels. It then works with only the organization's default access and settings, so a repository or an instruction set up for that channel doesn't apply. A notice in the thread points this out from time to time.

Ravi can move the conversation to an internal channel that belongs to a single workspace and mention `@Claude` there.